`migrate.database.url`, a setting in the server values file (`cma-server-values.yaml`) of a self-hosted Claude Managed Agents deployment on Kubernetes, is the first place to look for the connection string that `pg_dump` uses for the pre-upgrade backup. When it has no value, `database.url` supplies the string instead. Two edits are needed before you pass the string to `pg_dump -d '<connection-string>'`. Remove any password, since the command prompts for one. Change any certificate path so that it points at a copy on the machine where you run the backup.